A part-time bookkeeper for a landscaping company won't pass along a figure she can't trace. When the owner shows her an AI-generated labor percentage, her first question is where the underlying numbers are.

The report-builder skill in Anthropic's Small Business plugin answers that with the layout of its XLSX workbook. A summary tab comes first. After it there is one tab for each metric group, so sales, AR aging and labor would each get their own sheet if the report defines them as separate groups. The final tab holds the raw data that was pulled, placed there so the owner can check the math.

The skill also tells Claude to build the workbook with a script rather than by hand. The bookkeeper can open the last tab and compare the pulled records against the totals shown earlier in the file.